**The app is gone, but the daily job still runs**

Tobias coaches a youth rowing crew. During the season he kept a daily briefing on his iPhone Home Screen, made by Claude. In the autumn he took it off the screen and later deleted the Claude app, assuming everything had ended.

It had not. Claude-made widgets in Claude for iOS (beta on Pro, Max, and Ultra) can get content from a scheduled task, and that task keeps running when the widget is removed from the Home Screen, when the user signs out, or when the app is deleted.

Three actions stop it: asking Claude, deleting the task under Scheduled, or deleting the widget itself. The third has exceptions. Deleting the widget doesn't stop a task in a project or a task Tobias made himself, so for those he should ask Claude or delete the task under Scheduled.